**Q: Does Classmethod keep its Claude Code experience in-house, or does it reach other companies too?**

When Anthropic published its customer story, Classmethod was working to take these capabilities beyond its own engineering team and give its clients access to AI-powered development tools. The Japanese cloud integrator was also sharing know-how on AI-driven development and its deployment strategies, positioning itself to help other Japanese companies through the transition to AI-augmented engineering. The vision described in the story was to transform how software gets built in Japan by enabling small teams to match the productivity of much larger organizations with Claude Code.